**I'm new to this and reading the Zoom plugin's iOS Video SDK join example. Am I right that it gets the token before it even touches the SDK?**

That's right. In the iOS Session Join Pattern from the Zoom plugin for Claude, fetching the token is the first step, ahead of SDK initialization. The call takes the session name and user name:

```swift
let token = try await tokenClient.fetchVideoToken(sessionName: sessionName, userName: userName)
```

The resulting `token` is held until the join step, where it is passed to `videoSDK.joinSession(sessionName:userName:token:)` with the same two names:

```swift
try videoSDK.joinSession(
  sessionName: sessionName,
  userName: userName,
  token: token
)
```

Since the fetch is marked `try await` inside an `async throws` function, a thrown error there ends the function before any SDK call runs.